**I use `dontAsk` in the Claude Code CLI all the time, but I can't find it in the desktop app's mode selector. Which permission modes does Desktop actually have?**

The Code tab in Claude Desktop lists four permission modes: Manual, Accept edits, Plan, and Auto. `dontAsk` is available there only when you have set it as your default mode, which explains why you don't see it now.

The terminal CLI has the full set of permission modes, `dontAsk` among them. Desktop also has a Bypass permissions mode, but its availability depends on your plan and settings.